Given PNG images of Apple's statements for the three months ended September 30, 2023 and an extraction prompt, Claude Haiku 5.5 answered with structured Markdown tables. These covered overall net sales, a per-category breakdown, and a split of Total Products ($67,184 million) from Total Services ($22,314 million). Where the pages gave no explicit filing date, the model said so. This result is the Q4 FY23 sub-agent output printed in "Using Haiku as a sub-agent", the Claude Cookbook recipe dated March 13, 2024.